Every morning Amara retypes the two labels that her company's LLM gateway, the proxy in front of the model provider, expects on requests from Claude Code: a route and a tenant name. She tried saving them in her JSON settings on two separate lines, and the file stopped being valid.

Claude Code accepts `ANTHROPIC_CUSTOM_HEADERS` in the `env` block of a settings file. A JSON string can't span multiple lines, so the `Name: Value` pairs are separated with `\n`:

```json
{
  "env": {
    "ANTHROPIC_CUSTOM_HEADERS": "X-Org-Route: prod\nX-Tenant: example"
  }
}
```

Two cautions apply. Routing and tenant header names like `X-Org-Route` and `X-Tenant` count as headers that need approval. And if Amara puts them in a project settings file, Claude Code applies them under its rules for when it applies `env` values.